A key that persists in a session's event history is the result of handing it to a Claude Managed Agents (beta) agent as text. That happens when the API key is placed in the system prompt or in a user message, so neither is a safe channel. Two supported routes exist instead: a vault credential, which Anthropic adds to outbound requests outside the sandbox, and a custom tool, which your own application executes with the secret it keeps.